Deletion by the developer is what ends the storage of an agent transcript in Claude Managed Agents; until that happens, the transcript persists. The resource behind this behavior is the session, a long-running interaction that Managed Agents, currently in beta, treats as stateful. A developer who no longer wants a transcript from a finished session to be kept has to delete it.